**We pinned Claude Opus 5 for invoice parsing with a JSON schema. Could Anthropic route those calls to a newer generation without us changing anything?**

No. For structured outputs on the Claude API, where you supply a JSON schema for the response, the jump from Claude Opus 5 to a model later than Claude 5.5 happens only when you ask for it. There are exactly two places to ask: put the later model's name in the `model` parameter, or list it in a `fallbacks` entry for server-side fallback. If the later model appears in neither place, your schema request doesn't move to it. The same rule covers Claude Mythos Preview and every other model numbered 5.5 or lower.